Evidence accounts for six of the 24 tools that the Drata plugin brings to Claude. Creating it in the Drata platform uses `Drata_createEvidence`, fetching it uses `Drata_getEvidence`, listing it uses `Drata_listEvidence`, and removing it uses `Drata_deleteEvidence`. Evidence artifacts have their own pair on the Claude marketplace listing: `Drata_listEvidenceArtifacts` for listing and `Drata_deleteEvidenceArtifact` for deletion.